**Q: A colleague forwarded me "Unified Claude: What it means for admins." I work in security, so I assume it isn't aimed at me?**

That assumption is mistaken. Anthropic invites both admins and security teams to this webinar, so someone in your role is part of the intended audience. It is available on demand. The subject is unified Claude, the single experience that results as Chat and Cowork merge, viewed from the side of the organization. Anthropic's team looks at what is changing for your organization and when the changes happen, and the stated aim is that attendees leave knowing exactly how to make the switch.